**Auto-publish passing versions** is a toggle on the **Review and submit** step of a plugin submission in the developer portal for Anthropic's directory (claude.ai/directory/manage). It sets auto-publish, which lets later versions that pass the directory's checks go live by themselves. After submitting, the same choice is changed elsewhere, with the **Publish new versions automatically** toggle on the plugin's **Settings** tab. Anthropic can change a plugin's publish setting, so a developer who doesn't want later versions released automatically should turn auto-publish off.